Rafael's team type-checks all of its Python code. He defined a Claude tool schema, the definition that tells Claude what arguments a function expects, as a plain dictionary, and type errors show up further down where he uses it.

The Anthropic Python library has a type for this, called `ToolParam`. He imports it from `anthropic.types` and wraps the schema dictionary in it:

```python
from anthropic.types import ToolParam

get_current_datetime_schema = ToolParam({
    # your schema dictionary here
})
```

The dictionary placed inside is the one he already wrote, with its `name`, `description` and `input_schema`. Wrapping it gives better type checking and prevents type errors when the schema is used later in the code.

`ToolParam` is not strictly necessary for functionality, so a schema left as a plain dictionary still works. Rafael adopts it for the type checking alone.